**One constant for cache-read cost?**

*Code review question: our billing module has `CACHE_READ_RATE = 0.1` applied to every Claude model. Approve?*

Request changes, because the rate varies by model. A prompt caching read is priced as a share of the model's base input price, in three tiers:

- 2.5%: Claude Fable 5.2, Claude Fable 5.1, Claude Mythos 5.2, Claude Mythos 5.1
- 5%: Claude Opus 5.6, Claude Opus 5.5, Claude Sonnet 5.6, Claude Sonnet 5.5
- 10%: the other models

With the single constant, Claude Opus 5.5 reads would be estimated at $0.40 per million tokens, double the actual $0.20 (5% of $4). For Claude Fable 5.2 the estimate would be four times too high. Replace the constant with a per-model lookup.